The overrides object, written as `agent` with `type: "agent_with_overrides"`, lets a create request in Claude Managed Agents (beta) adjust an agent's configuration for that session alone. A session is an instance of an agent running in an environment. Typical uses are testing another model or handing the session one more tool, and neither requires publishing a new agent version. The stored agent resource is left as it was, and any other session built on the same agent keeps its configuration.

```python
session = client.beta.sessions.create(
    agent={
        "type": "agent_with_overrides",
        "id": agent.id,
        "model": {"id": "claude-sonnet-5-6"},
    },
    environment_id=environment.id,
)
```